A graduate student writing about AI in finance wants an example of a large investment firm explaining, on the record, how it vets and controls a frontier model. One fits her needs: "Working at the frontier: How Balyasny Asset Management evaluates and governs Claude Fable 5," an interview Anthropic published on September 17, 2026. Balyasny Asset Management (BAM) is a global, multi-strategy investment firm that manages roughly $38 billion in assets and has roughly 2,000 investment professionals and staff. The speaker is Charlie Flanagan, BAM's Chief AI Officer. He covers how the firm evaluates new models on thousands of real financial tasks, why it built its own platform for running agents, and what changed with the launch of Claude Fable 5. She should attribute the interview's claims to Flanagan.